A wedding-speech generator built on Claude Fable 5.2 sometimes hands a best man nothing usable the night before the reception. The PHP logs show that the Claude API declined the request and that no second attempt followed.

That outcome is the default. When `stopReason` is `'refusal'` and nothing more was configured, the refused request simply stops. Refusal fallbacks exist for this case: the request names a fallback model for a refused request to fall back to. They are opt-in, so the developer has to ask for them.

For Claude Fable 5.2 (`claude-fable-5-2`), the fallback model to name is `claude-opus-4-8`. On the server-side path, which is in beta, the PHP SDK opts in with two named arguments to `$client->beta->messages->create()`:

```php
fallbacks: [['model' => 'claude-opus-4-8']],
betas: ['server-side-fallback-2026-07-01'],
```